"All models" and "Beta" are the two values that the Managed Agents API shows for model coverage and status where prebuilt self-hosted workers are concerned. These workers belong to Claude Managed Agents and run session tool calls on hosts you operate. The pairing means that the beta label holds for every model: an agent on `claude-opus-5-6` uses a beta feature, and so does an agent on `claude-sonnet-5`.